**Surely the clock stops when a workflow is paused? I was planning to park runs overnight.**

It doesn't stop. Each workflow run in Claude Managed Agents (beta), meaning one execution of an agent-written workflow, has a lifetime limit that the agent can set when it starts the run. That lifetime keeps passing while the run is paused (idle), and time spent waiting on your client counts toward it as well. A run left parked can therefore reach its limit without doing more work. When that happens, `workflow_run.status_ended` carries an `error` result of type `timeout_error`:

```json
{"type": "error", "error": {"type": "timeout_error", "message": "..."}}
```

Plan any long pause around the run's lifetime limit, because pausing doesn't extend it.